**Q: I assume the abbreviation list in the anthropics/healthcare protocol template is standard boilerplate that I paste in unchanged. Correct?**

That's mistaken. Section 10.3, Abbreviations, of the clinical trial protocol template in Anthropic's anthropics/healthcare repository lists the abbreviations used in the template itself, and it says the list should be customized for each protocol. Customizing works in two directions: abbreviations your protocol does not use should be removed, and new abbreviations your protocol does use should be added. For example, a protocol that never uses GWAS (Genome-Wide Association Studies) would drop that entry, and an abbreviation introduced by the authors would be added with its meaning.